**Background compaction on Microsoft Foundry (hosted on Azure)**

Background compaction runs a summary request while the conversation continues on its full history. On Microsoft Foundry (hosted on Azure), it is a Messages API beta that requires `compact-2026-09-04` and supports only these models:

- Claude Opus 5.5, Opus 5, Opus 4.8
- Claude Sonnet 5.6, Sonnet 5.5, Sonnet 5
- Claude Haiku 5.5

This list is shorter than the one for Microsoft Foundry (hosted on Anthropic), which also includes models such as Claude Fable 5.2 and Opus 5.6.